A tour operator's developer, Inês, wants follow-up questions such as "How do I get there?" to make sense without pasting earlier answers back into each request. Message threads, a beta feature of the Anthropic Ruby SDK that keeps the conversation on the server, give her this pattern: create the thread once, then call `send_message` for each turn.

```ruby
thread = client.beta.messages.thread(
  model: "claude-sonnet-5-6",
  max_tokens: 1024,
  system_: "You are a concise travel guide."
)

reply = thread.send_message({role: :user, content: "Name one thing to see in Lisbon."})
puts reply.content.grep(Anthropic::Models::Beta::BetaTextBlock).first&.text

reply = thread.send_message({role: :user, content: "How do I get there from the airport?"})
```

The second call transmits the airport question alone and continues from the first reply. The system prompt parameter is spelled `system_`, with a trailing underscore. If Inês later gives the guide tools, `thread.tool_runner` runs the tool loop over this same thread.